**Same behavior, different spelling, no edits later**

A team that maintains both a Python and a TypeScript agent on Claude's beta browser or computer toolset can expect each setting to behave identically in the two SDKs. Whatever is chosen at construction stays, since options can't be altered afterward. Two names need no translation: `configs` and `confirm`. The rest do. TypeScript's `urlPolicy`, `filePolicy` and `toolConfigs` are `url_policy`, `file_policy` and `tool_configs` in Python, and the state report set by `browserState` in TypeScript comes from the `_browser_state` method in Python.